**Q: There's a "Project coordinator" switch in the Claude Code New project dialog. On or off?**

Leave it on. Turning off the **Project coordinator** toggle creates a classic project, the earlier kind of project in claude.ai chat and Cowork that groups conversations and reference files but has no threads. With the toggle on, you get a Claude Code project (public beta): one conversation where Claude acts as coordinator and starts threads, which are separate sessions that each do one piece of work. The toggle may not appear in your dialog, so this advice applies only if you see it.